Platform decides the beta header for adding or removing Claude's tools midway through a Messages API conversation, the beta called mid-conversation tool changes. On the Claude API, Claude Platform on AWS, Claude Models on Google Cloud (Anthropic managed) and Microsoft Foundry, both headers are accepted and `inline-tools-2026-09-15` is the one to send. Amazon Bedrock and Claude Models on Google Cloud (Google managed) do not support that header. Requests on those two use the header that works across all six platforms, `mid-conversation-tool-changes-2026-07-01`.